**Setting up the content moderation notebook**

The notebook for the Claude Cookbook guide "Content policy enforcement with Claude" requires Python 3.10+ and an `ANTHROPIC_API_KEY` set in the environment or a `.env` file. Setup installs two packages and imports from `engine.py` and `pipeline.py`, which sit next to the notebook:

```python
%pip install -U "anthropic>=2.0.0" python-dotenv
```

```python
from dotenv import load_dotenv
load_dotenv()
from engine import evaluate, validate_document
from pipeline import compile_policies, compile_single_rule, extract_fields
```

The API calls are real. A default run takes roughly 10 to 15 minutes and costs about a dollar, and `RUN_FULL_EVAL=1` doubles that.